Caching is not independent of every tool choice on Claude Platform. One tool, the one for searching tools, has a cache interaction that an engineer should understand when adding it to an application. It also needs to be set up in its own way, and it suits some situations, so the question of when to use it comes first. That tool is Tool Search.